Oracle AI Data Platform Workbench Spark Connectors is a plugin for Claude Code, listed in the Claude plugin marketplace on claude.com. It provides Spark connector skills for Oracle AI Data Platform Workbench. According to its listing, these skills address the data sources that workbench customers commonly need, spanning Oracle services, OCI services and external systems.